`scripts/smoke_chat.py` replays the sample conversations of the retail example in Anthropic's anthropics/commerce-agents repository:

```bash
scripts/smoke_chat.py --vertical retail
scripts/smoke_chat.py --vertical retail --merchant
```

The first form runs the three storefront turns listed in the retail README, and the second runs its five merchant portal turns. During the portal run, turn three is a chat approval of a restock, and it applies nothing until the change is approved on its card. Turns four and five follow that approval.